Submitting the details of a demand-side platform (DSP) and its go-live configuration to PubMatic is a task that can be carried out from Claude after a PubMatic account is connected. The account type associated with this task is Demand Partner. In the Claude marketplace, the function is called DSP onboarding, and it is one of the key capabilities of the PubMatic MCP connector, which is a Model Context Protocol integration.